Customers who use Claude in Microsoft Foundry and want their prompts and responses left unstored at rest after each API response have to ask for that treatment, and the request is subject to Anthropic's approval. It is offered to eligible customers. The arrangement being requested is called legacy zero data retention, or Legacy ZDR, and it still allows storage where the law requires it or where Anthropic needs it to combat misuse.